The `/pre-meeting` skill in Anthropic's Claude for Financial Advisors plugin bars any read of overlapping data, from either system and whether dispatched to a subagent or done inline, until the advisor answers which system is the book of record. If the advisor names the custodian and the portfolio system (source 2) is also an alts platform, that answer sends three reads: the custodian's shared-group read, source 2's narrowed read, and the held-away alts check's read to that same platform. The narrowed read never asks for balances or a household total to reconcile against.